The prompt caching feature of Claude Platform cuts processing time and cost by reusing a prompt prefix that was cached from a recent request. Two lifetimes exist. The 5-minute duration is the default, and every use of the cached content refreshes it at no extra cost. The 1-hour duration keeps content cached longer in exchange for a higher cache write price than the default has.